A library catalog system in Java has an admin page that shows the available Claude models, requested with a beta header. After the upgrade to v3 of the Java SDK, which uses Claude API version `2026-10-21`, the params builder offers no `addBeta` method.

In `com.anthropic.models.models`, `ModelRetrieveParams` and `ModelListParams` no longer have `betas()`, and their builders have neither `betas` nor `addBeta`. Classes with the same names live in `com.anthropic.models.beta.models`, and those are what the methods on `client.beta().models()` take. The developer changes the imports and the call:

```java
import com.anthropic.models.beta.models.ModelListPage;
import com.anthropic.models.beta.models.ModelListParams;

ModelListPage page = client.beta().models().list(ModelListParams.builder()
    .addBeta(beta)
    .build());
```

The builder chain reads as it did before, when it was passed to `client.models().list`. Models from the beta methods are `BetaModelInfo` where the non-beta methods give `ModelInfo`.